**Q: Claude ran my formatter in a cloud session and I know it touched a few files, but they aren't in the diff. Did the changes get lost?**

Probably not; the file list just may not show them yet. In a Claude Code cloud session, the diff view compares the session's changes with the base branch by default, and in that comparison the file list can leave things out. If nothing has been pushed so far, edits produced by commands Claude ran, a formatter being a typical case, may be absent. Once a push has happened, the gap shifts: anything changed after the most recent push can be missing. Either way the fix is the same. Tell Claude to commit and push, and the missing change gets added to the list.